# How to Fill In the Agent Inventory (single-agent-loop-kit, Step 0)

During the audit step of the skill in Anthropic's single-agent-loop-kit, Claude records every agent of a multi-agent system in an inventory file.

1. **Create the file.** Copy `templates/inventory.tsv` from the skill's folder to `single-loop/inventory.tsv` in the repo. Add one row per agent, keep every cell on a single line, and separate items with semicolons. This file is the backing record; the person reads the plan instead.

2. **Fill the fourteen columns:** `agent`, `owner`, `prompt`, `tools`, `invoked_by`, `returns`, `talks_to_user`, `context_read`, `traffic`, `chains_with`, `evals`, `verdict`, `evidence`, `confidence`.

3. **Use the fixed values.** For `invoked_by`, write `handoff` (takes over the conversation), `tool_call` (returns to the caller), `pipeline` (fixed position in a sequence) or `entry` (the router or main agent). For `returns`, write `free_text` or `structured`. Mark `talks_to_user` as `yes` only when the agent's words reach the user without another agent rewriting them. Give prompt size in rough tokens, using characters divided by four.

4. **Run the trace script if traces exist.** The export needs one line per subagent call with a trace id, a timestamp and the agent name:

```bash
python3 <skill folder>/scripts/coupling_map.py traces.jsonl
```

The output covers volume, time share, the most common sequences and the pairs that run back to back. Add `--exclude <name>` only if the router itself appears as an agent in the file. Without traces, derive chains from the code, where one agent's output is another's required input, and mark the traffic columns as inferred.

5. **Rate confidence.** Write `high` when code and traces both show the verdict, `medium` when only one does or traffic is inferred, and `low` for a guess the owner has to confirm.